"How Anthropic enables self-service data analytics with Claude", which Anthropic published on June 3, 2026, says that agentic analytics changes who the end user of a data model is. That user is no longer a data expert such as a data scientist. It is now agents acting on behalf of users with varying degrees of data expertise or understanding of the underlying infrastructure. The consequence, according to the authors, is that results can't require the user to validate their underlying correctness, because the end user doesn't know.